A retired engineer in Munich installed the Claude desktop app and has been clicking around the conversation window, looking for a way to make the buttons and menus appear in German. The control he needs is the display language setting, and it is reached through the profile menu. The steps are the same on Claude's web and desktop apps:

1. Click the profile icon in the lower left corner.
2. Go to the "Language" section.
3. Choose the preferred language, in his case German.

This changes the language of the interface. It does not change the language Claude speaks and listens to in voice mode, which has a separate setting of its own.